Keeping a post-closing M&A tracker current means getting new information into it, and Anthropic's corporate-legal plugin (claude-for-legal repository) offers two routes for that. An attorney can state the change directly, for example "We got the Salesforce consent," or can hand over a status document to be parsed. These routes are called the manual update and the upload update. Both belong to Mode 4 of the integration-management skill, which is invoked with the `--update` flag and an optional deal code:

```
/corporate-legal:integration-management --update [--deal [code]]
```